A freelance copywriter named Dev spends part of every week clicking through reporting screens and downloading spreadsheets just to learn how often a phrase is searched. He would prefer to type a question and read the answer. The Ubersuggest plugin, listed in the Claude marketplace, is described as working that way. According to its listing, the plugin brings SEO (search engine optimization) research directly into Claude: users ask questions in plain language and get real search data, with "no dashboards, no exports." The listing also says where the numbers come from, namely the same dataset that powers ubersuggest.com. For Dev, that means he could ask Claude in an ordinary sentence about a phrase for a client's page. He first has to connect his Ubersuggest account, and his data access follows his plan limits.